**Clear confirmation after a loading failure, with its accepted-risk variant**

The clear confirmation on the Security posture page in claude.ai normally gains a sentence when a comment could not be loaded: "Clearing also deletes any comment that couldn't be loaded." An accepted risk on an automatic control or an information-only control gets the word "reason" in that sentence. The refusal messages follow the same pattern for such an accepted risk, using "accepted risk" in place of "attestation" and "reason" in place of "comment."